**Who runs a tool in Claude Managed Agents**

An agent in Claude Managed Agents can call three kinds of tools, and the clearest way to tell them apart is to ask whose infrastructure executes the call.

The first kind is the set of prebuilt Claude Agent tools, declared as `agent_toolset_20260401`. They cover file operations, bash, web search and similar work. Where they execute depends on the environment type. With a `cloud` environment, Anthropic runs them on the session's container. With a `self_hosted` environment, your own worker supplies the file and bash tools and runs them. The two web tools are the exception to that split: `web_search` and `web_fetch` execute on Anthropic's servers whether the environment is `cloud` or `self_hosted`.

The second kind is MCP tools, declared as `mcp_toolset`. These are capabilities that connected MCP servers expose. Anthropic's orchestration layer runs them, and you grant access one server at a time through the toolset.

The third kind is custom tools, which your application runs. When the agent wants one, it emits an `agent.custom_tool_use` event. Your code reads the event's `evaluated_permission`, and if the call is allowed, it runs the tool and returns the outcome in a `user.custom_tool_result` event.

Consider a session in a `self_hosted` environment that uses all three kinds. A `bash` call runs on your worker, a `web_fetch` call runs on Anthropic's servers, an MCP call goes through Anthropic's orchestration layer, and a custom tool call waits on your application to handle it and reply.